**Why an Agent SDK application sees no effort level on init**

A TypeScript Agent SDK application reading its init message will not find the session's effort level there, even though the `SDKSystemMessage` type has a place for it. Claude Code includes that value only in the init message that goes to Remote Control clients. Those clients receive the level for the next turn as `"low"`, `"medium"`, `"high"`, `"xhigh"` or `"max"`, or they receive `null` if Claude Code sends no level. The field is named `effort`, and Agent SDK v0.3.234 or later is needed for it.